**`platformKeys` for exchange accounts**

`platformKeys` is the variable that carries an exchange account's credentials in the TRES `updateBatchInternalAccounts` mutation. According to the tres-wallets-upload skill, part of the TRES Finance plugin for Claude Code, its value must be a JSON string, not an object. It is built from pairs of `field.mapping` (the mapping key that Tres Finance returns for each credential field) and the value collected from the user:

```json
"platformKeys": "{\"api_key\": \"...\", \"api_secret\": \"...\"}"
```